**Q: I want to use one of the agents in anthropics/claude-for-legal through the Managed Agents API. Do I have to maintain a separate copy of its prompt from the Claude Code plugin version?**

No. Every agent in Anthropic's GitHub repository anthropics/claude-for-legal ships two ways: as a Claude Code plugin, found in the vertical directories at the repo root, and as a Claude Managed Agent template that your platform team deploys behind its own workflow engine. Each directory under `managed-agent-cookbooks` is a deploy manifest that references the canonical system prompt and skills from the matching plugin. That arrangement leaves one source of truth for both surfaces. The repository summarizes it as "Same agent, same skills — pick your surface."